An IT support technician gets tickets from staff who can't enter training calls embedded in the company portal. The page spins and gives up in the office, though it loads fine from home.

The Zoom plugin in Anthropic's knowledge-work-plugins repository has a checklist for Zoom Meeting SDK Web complaints such as "Join meeting failed", "Joining meeting timeout" and "Browser doesn't support gallery view". Its reference "Forum-Derived Top Questions (Meeting SDK)" says to confirm:

- `crossOriginIsolated` / SharedArrayBuffer requirements, if the page uses features that need them
- HTTPS and correct COOP/COEP headers, when required
- that ad blockers, CSP or corporate proxies aren't blocking Zoom assets

Because these failures happen only on the office network, the technician has reason to look at the corporate proxy first. The first two checks are conditional and depend on the features in use.